After changing the function that assembles prompts, a developer at a trivia-night service is about to submit 15,000 question-writing requests to Claude in bulk. The plan is to treat an accepted submission as proof that the new code works.

With the Message Batches API, acceptance proves no such thing. Every entry in a batch carries a `params` object of standard Messages API parameters, and the API validates those objects asynchronously. Validation errors come back only when processing of the entire batch has ended. A mistake repeated across all 15,000 entries would surface at the finish, and while most batches complete within 1 hour, processing can run up to 24 hours.

The safer order is to take one `params` object from the new function, send it as a regular Messages API request, fix whatever that call rejects, and create the batch afterward.